**My MCP server could read an agent name out of the tool arguments, but anything can claim a name. Does Claude Managed Agents offer caller identity that I can actually check?**

On a self-hosted server, use agent tokens. When you enable this optional feature, the server sends a token along with an agent's MCP calls, and the system on the receiving end uses it to verify which agent is making the call.

The token has two defining properties: it's signed, and it's short-lived. Your self-hosted server is its own token issuer and signs a token for each agent, which is the replacement for the workload authorization grants that Anthropic signs on the hosted service. Agent tokens themselves are available only when you self-host.